**"Who to follow" delta in Field monitor: what is it, and what's it based on?**

It is a list of people that step four of the prompt asks for in the Field monitor quickstart for Claude Managed Agents. The agent is told to name those whose posts drove the most discussion during the lookback window, the recent period being scanned (7 days by default). The prompt names three measures of discussion: HN points, citations and RT velocity.

The list is kept separate from the theme clusters, the groups of posts that make up the main write-up. Clusters are named for a claim or shift, while the "who to follow" delta names people.